The Railway plugin for Claude Code supports four data stores on Railway: Postgres, Redis, MySQL and MongoDB. For object storage it works with S3-compatible storage buckets. Beyond data, its supported features include custom domains, private networking and multi-region deployments, all managed by asking Claude from within Claude Code.